`first_id` and `last_id` are the values that a page of Claude Platform Compliance API results returns for use as pagination cursors, on endpoints that page with `after_id` and `before_id`. Copy the value from the previous page into the next request, and stop once `has_more` is `false`. Cursors are opaque strings, so a client should never construct one from an object ID. A cursor that cannot be decoded returns a 400 `invalid_request_error`.